**Our alerting flagged a Claude Message Batch request as failed because its span says `ERROR`, yet the batch results show it succeeded. Which should I trust?**

Trust the batch's results, which hold each request's outcome. The Claude API can process a batch request more than once, and so a single request may produce several `anthropic.messages.create` OpenTelemetry spans, each in a separate trace. When an attempt fails and the API retries it, that attempt's span can show `ERROR` although the request succeeds later.

Retries affect content too. With Full content, the reply and the content on tool spans appear only in the trace for the attempt that produces the result; traces of other attempts lack them.